Finding a method in the Zoom Video SDK for Windows means moving through five levels of objects: start with `IZoomVideoSDK`, look at what a method returns, and continue into that returned type. For example, `getSessionInfo()` returns an `IZoomVideoSDKSession*`, whose `getMyself()` returns an `IZoomVideoSDKUser*`. This way of navigating is laid out in an API reference drawn from https://marketplacefront.zoom.us/sdk/custom/windows/. That reference is part of the partner-built Zoom plugin in Anthropic's knowledge-work-plugins GitHub repository, at the path `skills/video-sdk/windows/references/windows-reference.md`.